Until a new capability becomes part of the standard API, a developer on Claude Platform reaches it by opting in on the request. Thinking between tool calls on Claude Haiku 4.5 and Claude Opus 4.5 is in that state on the Messages API: it has Beta status and additionally depends on extended thinking, which is deprecated. The opt-in mechanism is the beta header, and the one for interleaved thinking is `interleaved-thinking-2025-05-14`.